Now that colleagues from five departments submit prototypes, a design lead worries that the product will start to look like a patchwork. "The Claude Code guide for startups" (August 20, 2026) acknowledges the risk, saying the line between "everyone ships" and "piecemeal" can be a thin one. Its answer is skills, which it describes as reusable instruction files that encode a team's standards and context.

Prototypes still have to be integrated into a product that feels like a cohesive whole, whoever made them. The guide says skills can help keep development aligned as building becomes more democratized. It adds a second benefit: skills can get new developers and non-technical employees onboarded and running quickly. The design lead's step is to write her team's standards and context into skills and share them with everyone who builds with Claude Code.